Two unrevoked entries under **Certificates** put a Claude Enterprise MCP tunnel at its certificate authority (CA) limit. Take the first case that matches:

1. A replacement is partway done and setup didn't stop at the limit: continue with the old fingerprint you recorded, making no room.
2. Two clusters or first hosts each use one CA: remove one install.
3. Anything else: revoke an unused certificate.

Where setup did stop at the limit, free a slot and pick up at **Run setup** with the recorded old fingerprint; the procedure is not restarted.